**A progress bar that stays at zero**

A game studio's tools programmer sends 200 lines of dialogue to Claude for localization in one batch. His progress bar divides finished requests by the total, and it sits at 0% for the whole run.

That follows from how the Claude API's Message Batches API counts. The `MessageBatch` object's `request_counts` tallies requests under `processing`, `succeeded`, `errored`, `canceled` and `expired`, each defaulting to 0. Requests start as `processing` and move to another status only once processing of the entire batch ends, so the other four stay zero until then:

```json
"request_counts": {
  "canceled": 0,
  "errored": 0,
  "expired": 0,
  "processing": 200,
  "succeeded": 0
}
```

The five values always add up to the number of requests in the batch. The tallies suit a final report of outcomes, not a live percentage.